**How a platform's customer gets data encrypted under their own key**

For Anthropic to encrypt certain data at rest with a key that a platform's customer holds, three parties act in order. First, the customer makes a new key in their own AWS KMS, Google Cloud KMS or Azure Key Vault account and passes along its details. Next, the platform company handles registration with Anthropic; the customer doesn't. Last, Anthropic encrypts with the registered key. This arrangement is the optional customer key of Enterprise Frontier Safeguards (EFS) on Claude Platform.